**The cost of a hand-built refusal retry**

Retrying a declined request on another Claude model has a possible cost: the prompt-cache charge can be paid once for the original attempt and again for the retry. Developers who write this retry logic themselves, triggered by `stop_reason: "refusal"` in a Messages API response, have a way to avoid the duplicate payment where the feature works. It is called fallback credit.